Gallery view and HD features in a Zoom Meeting SDK Web app should be handled as best-effort, with a graceful fallback, if cross-origin isolation cannot be achieved. An enterprise proxy or an incompatible embed can put an app in that position. This is the third and last action listed in "Web: SharedArrayBuffer and Gallery View", the Meeting SDK Web reference included in the partner-built Zoom plugin for Claude.